**In the TRES Finance ERP rule suggestion skill, how does a rule in rules.json get marked as the default or as an ignore rule when it's sent to upsertRule?**

The tres-erp-rule-suggestions skill, part of the TRES Finance plugin for Claude Code, drafts rules in a `rules.json` file and then converts each one into the input for `upsertRule`, which applies it on Tres Finance. Two flags control the rule's kind. A rule with `is_default: true` is sent as `type: "DEFAULT"`, while one whose `is_default` is false or missing is sent as `type: "CUSTOM_RULE"`. Separately, `is_ignore: true` becomes `isIgnore: true`, which marks an ignore rule: transactions that match it are excluded from the journal.

```json
{
  "name": "Spam",
  "conditions": {
    "tags": ["SPAM"]
  },
  "accounts": {},
  "is_ignore": true
}
```

This rule has no `is_default`, so it becomes a `CUSTOM_RULE` with `isIgnore: true`.